**An unfamiliar line in the git configuration**

Ingrid looks after developer tooling for her company's monorepo. Reviewing a colleague's clone, she spots `extensions.worktreeConfig` enabled in `.git/config`, and nobody remembers typing it.

The colleague uses Claude Code's `worktree.sparsePaths` setting, which checks out only the listed directories and root-level files when Claude creates a git worktree. That relies on git sparse-checkout, and sparse checkout requires git to enable `extensions.worktreeConfig` in the repository's shared `.git/config` for as long as a sparse worktree exists. The entry is therefore expected while one is on disk.

Cleanup has a condition. Claude Code removes the entry after the last worktree is removed, but only when Claude Code was the one that added it. If the entry was already there from some other origin, Ingrid will still see it after every worktree is gone.